TLS termination for a self-hosted Claude Managed Agents server is handled by a proxy placed in front of port 8400. This is how the console, the server's browser interface, is served over HTTPS, and it is one step in an administrator's sign-in setup. If the console is reached over plain HTTP, signing in works at two addresses only: `localhost` and `127.0.0.1`.